Users who need the same skill ask for it in different ways. One writes formally and another casually, some never mention the skill or the file type, some have an uncommon use in mind, and some requests could go to a competing skill even though this one ought to win. To test a skill's description against all of these, Anthropic's skill-creator skill (claude-plugins-official repository on GitHub) has Claude cover each situation in its should-trigger queries, the eval prompts where invoking the skill is the correct outcome.